# Questions a new engineer asks about guardrails and system prompts on Claude Platform

**Which products does Claude Platform call promptable?**
Promptable offerings give end customers (the customers of your business) something close to general API access to Claude: they type open-ended instructions and receive open-ended output. A coding assistant is the typical case. The other class, non-promptable, includes a meeting recap, a fraud check and a shopping assistant that returns nothing but your own listings.

**The shopping assistant accepts free text. Why isn't it promptable?**
One restricted side is sufficient. Shoppers phrase requests however they like, yet what comes back is confined to the catalog. An offering may restrict what goes to Claude, what comes from Claude, or both, provided that guardrails in the product make the restriction hold.

**Does our system prompt count as that restriction?**
Not alone. If people can type their own requests, the instructions are open-ended even when your product adds a system prompt. To be classed as non-promptable, the product needs guardrails that enforce its limits.

**What do limited instructions look like?**
End customers click a button, pick an option or supply content, and you are the only one who writes the instructions. The meeting recap works this way: you author the instructions and people receive a summary.

**Our assistant covers one field only. Is that a limit?**
A narrow subject, such as legal research, doesn't change the class. The assistant remains promptable if end customers ask in their own words and see Claude's answers as written.

**Who settles an unclear case?**
Contact your Anthropic account team before going live, and describe what end customers can enter, what they see and how you enforce the limit. Treat the offering as promptable until you have an answer.